**Does every Claude reply trigger a usage request to the gateway?**

*A coworker told me Claude Desktop calls our LLM gateway's `/api/oauth/usage` endpoint after each response, which would double our request count for heavy users. True?*

Not true. Claude Desktop does request usage after Claude's replies, but it caps the frequency, and the cap depends on how close the user is to a limit. At 75% or more of a limit, the app asks at most once a minute. Below that share, it asks at most once every five minutes. A user at 40% who gets ten replies in five minutes doesn't cause ten usage requests.

Other events add their own calls: app start, the user returning to the app, a limit reset, and opening **Settings > Usage**.